Reply mode and the restricted runner pool are the two exceptions in the last step of a Claude Tag settings sync, which otherwise sends what differs and clears what is undeclared. The reply mode, how Claude takes part in a Slack channel, can't be cleared, so leave it out unless the configuration declares one. A restricted runner pool is an environment that only some members may use. If the API refuses the environment with `runner_pool_restricted`, resend the other settings and report the difference to an organization owner. The Claude Tag API is in beta, for Claude Enterprise organizations only.